Paying for the default effort level on Claude Fable 5 brought no measurable improvement on any of four benchmarks that Anthropic ran: WideSearch, DeepWideSearch, BrowseComp and GDPval. A cheaper setting reached the same accuracy for roughly 70% to 87% of the default's cost. That setting was `medium` effort, which a developer can select per request on Claude Platform as one way to trade cost against intelligence.